**I do pipeline research, and most of my questions are things like "what's in development with this mechanism of action?" Can Claude filter that way through AdisInsight?**

Yes. The AdisInsight connector for Claude, powered by Springer Nature, lets you search and explore drug pipelines by mechanism of action. Its Claude marketplace listing also names developer, therapeutic area and development phase as ways to search pipelines, and it cites 40+ parameters. You could start from a particular developer, from a therapeutic area, or from a phase of development instead of from a mechanism. Among the connector's tools are `search_drugs` and `get_drug`.